**I'm on a Claude Code build older than v2.1.260. `claude rm` refuses over unpushed commits, doesn't tell me which ones, and offers no discard option. Am I stuck with this background session?**

You can still delete it. Before v2.1.260, the refusal didn't name the branch or commits and had no discard route, so you remove the worktree with Git first and the session second:

```text
git worktree remove --force --force <path>
claude rm <id>
```

Use the path that the refusal printed. The repeated flag isn't a typo: Git needs `--force` twice for a locked worktree.

This route loses any uncommitted changes in the worktree. The branch and its commits are kept.